The entity-compliance skill, part of the corporate-legal plugin in Anthropic's `anthropics/claude-for-legal` repository, finishes its initialise mode by writing the tracker. In this third and last step, the skill tells Claude to generate a YAML file that lists all of the company's entities together with their calculated filing requirements. The file is written to this path:

```
~/.claude/plugins/config/claude-for-legal/corporate-legal/entities/compliance-tracker.yaml
```